**Answering Claude's prompts from your own interface**

Sofia is building an internal web dashboard on top of Claude Code and wants teammates to respond to Claude's questions in the browser.

A `PreToolUse` hook, which runs before a tool call, can answer for the user on tools that require user interaction, such as `AskUserQuestion` and `ExitPlanMode`. Her hook does three things:

1. It reads the tool's input from stdin.
2. It collects the answer through her dashboard.
3. It returns `permissionDecision: "allow"` together with `updatedInput` holding the answer, so the tool runs without prompting.

In a `-p` run, these two tools are offered only when there is a permission host, such as an Agent SDK `canUseTool` callback.

Some MCP tools are out of reach. If a server marks a tool with `_meta["anthropic/requiresUserInteraction"]`, a hook that allows the call can't skip its approval prompt, with or without `updatedInput`.